The MDM (mobile device management) deployment examples in the anthropics/claude-code GitHub repository come with a warning in their README: "These examples are community-maintained templates which may be unsupported or incorrect. You are responsible for the correctness of your own deployment configuration." The warning sits above the table of files in `examples/mdm/README.md`, which lists templates for delivering Claude Code managed settings through Jamf, Iru (Kandji), Intune, or Group Policy.